A platform engineer, Oleg, limited which models his developers can pick in Claude Code by using the `availableModels` allowlist in server-managed settings. He assumed Slack would match. Then a colleague got Claude in Slack to use a model outside the list, while another couldn't find a model that is on it.

Both results are possible with Claude Tag, which is Claude working in Slack. On the Team plan, Claude Tag doesn't apply the `availableModels` allowlist from Claude Code server-managed settings. On the Enterprise plan, it applies the allowlist in only some organizations, so Oleg shouldn't assume that the list governs Slack.

The missing model has a separate explanation. Whether or not the allowlist applies, Claude Tag offers only the models it supports. A model that the allowlist includes can therefore be absent in Slack.